**Checklist, please: what must exist in our Google Cloud account before EFS can use a Cloud Storage bucket?**

For customer-owned storage on Google Cloud Storage in Enterprise Frontier Safeguards (EFS), which is in beta, you create four things in your own cloud account:

1. The Google Cloud Storage bucket.
2. An encryption key, which encrypts the bucket.
3. Custom roles.
4. Grants to Anthropic's accounts, which give Anthropic access to the bucket.

The grants are the piece that differs from the Amazon S3 version. On S3 you create a bucket, a key, and roles, and the roles provide Anthropic's access. On Google Cloud Storage, the grants to Anthropic's accounts provide it.